An MCP (Model Context Protocol) client can state its protocol version, its name and version, and its capabilities inside the same message that requests a server's tool list. In the sample request of the 2026-07-28 schema, a client called `ExampleClient`, version `1.0.0`, does this with keys prefixed `io.modelcontextprotocol/`:

```json
{
  "jsonrpc": "2.0",
  "id": "list-tools-example",
  "method": "tools/list",
  "params": {
    "_meta": {
      "io.modelcontextprotocol/protocolVersion": "2026-07-28",
      "io.modelcontextprotocol/clientInfo": { "name": "ExampleClient", "version": "1.0.0" },
      "io.modelcontextprotocol/clientCapabilities": {}
    }
  }
}
```

All three keys sit in the `_meta` object inside `params` of the `tools/list` request.